The knowledge-wiki quickstart in anthropics/claude-quickstarts splits its work between two models by default. The agents that read, namely the extractors, resolver, analyzers, organizer and analysts, run on `claude-haiku-5-5` (Claude Haiku 5.5). The lead agent, which writes the dynamic workflow, runs on `claude-sonnet-5-5` (Claude Sonnet 5.5), as does the raw-documents baseline, which searches the documents with no wiki. The recorded `core` run used these defaults.